**Organization-level 400 errors on approve and deny**

Two 400 messages from the Claude Enterprise Admin API's approve and deny endpoints for spend limit increase requests concern the organization's setup. "this endpoint is not supported for this organization type" means the organization isn't on an Enterprise plan. "overage billing is not enabled for this organization" means usage credits aren't enabled, which the Primary Owner can change under Billing settings in Claude. The two errors match the prerequisites of the API, which is in public beta.